**Worked example: a developer brings an application to Eksplane**

Suppose a developer has heard of the Eksplane AWS/EKS platform and wants first to see it working, then to run an application on it. The Eksplane plugin, which the Claude marketplace lists as "Eksplane for AWS", offers skills across that range: trying the whole platform and practising on it without an AWS account, setting it up, adding environments, onboarding applications, deploying and reviewing plans.

At the outset the developer has a Linux machine but no AWS account. The `try-it` skill suits this stage, since it runs the full platform and a sample shop on that one machine. A GitHub Codespace is the other option the listing names. The developer practises on this installation.

Later the developer asks to prepare their own application for Eksplane. That request matches `onboard-app`, whose description covers four pieces:

- the Dockerfile, which defines the container image;
- the workload Helm chart and its values, Helm being a packaging tool for Kubernetes;
- the ECR repository, in Amazon's container image registry;
- the paired image/release projects in `app_deploy`, which use CodeBuild, the AWS build service.

Shipping the release falls to another skill, `deploy`. It previews with the deploy scripts and applies non-production changes, while production is handed to the operator. The order at the end is fixed in the skill's description: the CodeBuild image build runs before the release.